**`kubectl replace` for rotating an Agent Proxy secret**

`kubectl replace -f -` updates the Kubernetes Secret that holds a value for Claude Code's self-hosted Agent Proxy. Take the command that created the Secret, add `--dry-run=client -o yaml`, and pipe the output to `kubectl replace -f -` with the same context and namespace. The flags and the pipe go before `; unset TOKEN`:

```bash
read -rs TOKEN && [ -n "$TOKEN" ] && printf 'Bearer %s' "$TOKEN" | kubectl --context '<context>' -n '<namespace>' create secret generic example-api-token --from-file=example-api-token=/dev/stdin --dry-run=client -o yaml | kubectl --context '<context>' -n '<namespace>' replace -f -; unset TOKEN
```

Paste the token only when the command waits for it.